On his first week at a fitness startup, a junior engineer wires a "Join class" button to a video call in the browser. Clicking it returns error code `2`, and nothing opens.

The error-code reference for the Zoom Meeting SDK for Web, part of the Zoom plugin for Claude in Anthropic's knowledge-work-plugins repository, names code `2` MEETING_NOT_INIT. The meeting has not been initialized, and the fix is to call `init()` before `join()`. His button needs to run the two calls in that order.

Code `2` is one of three general codes in the 0-2 range. Code `0` is SUCCESS, meaning the function was invoked successfully and nothing needs fixing. Code `1` is FAIL, a general function error, and the reference advises checking the parameters and the SDK state when it appears.